# Reporting in the Zoom Events API

The partner-built Zoom plugin for Claude, kept in the GitHub repository anthropics/knowledge-work-plugins, includes an endpoint inventory for the Zoom Events API at `skills/rest-api/references/events.md`. The inventory groups operations by tag, and every path is relative to the base URL `https://api.zoom.us/v2`. Its Reports tag holds seven operations, and each of them uses GET.

Six of the seven belong to an event and share the prefix `/zoom_events/events/{eventId}/reports/`:

| Path after the prefix | Operation ID |
|---|---|
| `chat_transcripts` | `ChatTranscriptsReport` |
| `custom_reports/{customReportId}` | `getCustomEventReport` |
| `event_attendance` | `EventAttendanceReport` |
| `sessions/{sessionId}/attendance` | `SessionAttendanceReport` |
| `survey` | `EventSurveyReportApi` |
| `ticket_registration` | `EventRegistrationsReport` |

Three of these concern turnout and sign-ups. The `event_attendance` path returns the event attendance report, which the inventory labels "Live or Lobby". The `sessions/{sessionId}/attendance` path narrows attendance to one session. The `ticket_registration` path returns the event registrations report, even though its path says "ticket" and its operation ID says "EventRegistrations".

The seventh report is addressed through a hub instead of an event. It covers registrations for a Video On-Demand (VOD) channel and lives at `GET /zoom_events/hubs/{hubId}/vod_channels/{channelId}/reports/registrations`. Its operation ID is written `VodChannelReigistration`, with that spelling.

Outside the Reports tag, a separate Registrants tag offers two list operations, both GET. An event's registrants come from `/zoom_events/events/{eventId}/registrants` (`getRegistrants`), and a session's attendees come from `/zoom_events/events/{eventId}/sessions/{sessionId}/attendees` (`getSessionAttendeeList`).